Exporting Canva designs from Claude is served by a group of three tools. By their names, one performs the export (export-design), one retrieves the formats (get-export-formats) and one retrieves the status of a design export (get-design-export-status). This group belongs to the Canva connector, which appears in the Claude marketplace on claude.com.